**I'm new to evals. I always thought repeating each case only caught flaky runs, and that the case count was what made the score precise. Is that wrong for a Claude API eval?**

It's half the picture. Cases and reps (repeat runs of each case) are two knobs on the same dial, and both reduce noise. The noise floor, which is the ± uncertainty on the difference between two variants, depends on n × R, cases times reps. For a pass rate it is roughly `1/sqrt(n·R)`, so by that estimate 50 cases × 4 reps and 100 cases × 2 reps both land near ±7 points.

Because they work together, budget both at the time you size the case set, not afterwards.